**Two checks before appending text to tool results**

Code that relays a user's mid-task comment to Claude usually tucks it in as a text block after the final result. Before doing so, inspect the turn being answered. Did it also call a server tool whose result is still missing? Did it use programmatic tool calling? A yes to either means the comment has to wait and ride in the next user message, because the Claude API results message for such a turn must consist only of `tool_result` blocks.